Fatima, a data engineer, is adapting a teammate's script to run against Google Cloud (Anthropic managed). The script registers a KMS key and reads `$ANTHROPIC_API_KEY`, a variable that she doesn't have. She is about to ask someone to issue her one.

She can skip that request. When the beta Create External Key endpoint is called on Google Cloud (Anthropic managed), a Google access token authenticates it in place of an Anthropic API key. The header keeps its bearer form, and the `gcloud` command supplies the value:

```bash
-H "Authorization: Bearer $(gcloud auth application-default print-access-token)"
```

Fatima also points the POST at `https://claude.googleapis.com/v1/projects/$ANTHROPIC_GOOGLE_CLOUD_PROJECT/locations/global/claudeOrganization/invoke/v1/organizations/external_keys`. The result is an external key config owned by her organization, which records the KMS key's provider details so that workspaces can attach to it and encrypt their data under it.